Keeping an avatar looking authentic depends on how the prompt opens, according to the QuickDesign skill. The skill says that wording like `Compose a frame...` triggers regeneration of the image, and the avatar's authenticity is lost. Wording like `Edit @Image1: ...`, where `@Image1` labels the first attached reference image, is the edit-style form Claude should use instead. Checking for edit-style over compose-style phrasing is the last step in the checklist that closes the skill's multi-reference pattern guide in the anthropics/claude-plugins-community repository.